At run time, a service that starts Claude Managed Agents sessions needs the agent and environment IDs, and a scheduled agent needs its deployment ID as well. Those values belong in the service's own config or environment variables, so that it keeps no dependency on the lockfile. Filling them in is a one-time copy after `ant apply`. Take the path that the plan printed for each file and look it up as a key, as in `resources["./agents/<name>.md"].id`, inside `claude-lock.json`.